**"I set it to true and nothing changed"**

Renee joined an insurance company's platform team and wants Claude Code to write workflows that spread a big refactor across agents, as it did at her last job. She puts this in `~/.claude/settings.json`, restarts, and still has nothing:

```json
{
  "enableWorkflows": true
}
```

Her JSON is correct. `enableWorkflows` turns these dynamic workflows on or off for one person, but `true` can't bring them back while any source turns them off. The `disableWorkflows` setting and the organization's workflows policy both take precedence over it.

Renee should look for `disableWorkflows: true` in her settings files, confirm that `CLAUDE_CODE_DISABLE_WORKFLOWS` isn't set for the session, and ask her administrator about managed settings and the workflows policy. Whichever source is turning workflows off has to change before her own value takes effect.